**Giving every Claude Desktop user the same named SSH connections**

To have a list of named SSH connections waiting in every user's Claude Desktop environment picker, first check how devices got their configuration. If the administrator delivers the Claude Desktop configuration to devices, the connections are defined in that configuration. If users applied it themselves on their machines, the connections are defined in Claude Code's managed settings. In both places, the key that holds the connections is called `sshConfigs`.